**Do members need repository access to get organization plugins?**

No. A member of a claude.ai organization can get plugins that come from a private repository without being able to open that repository, and nobody asks for the member's Git credentials. The repository is reached with a connection that belongs to the organization: its GitHub connection or its GitLab connection, depending on the repository's host. Through that connection Claude reads the plugin marketplace's default branch. The mechanism doing this work is organization sync.